**Why Cowork plugins are easy to build, edit, and share**

Ease of building, editing, and sharing comes, according to Anthropic, from a single design choice: each piece is based on files, whether it is a skill, a connector, a slash command, or a sub-agent. To get a good fit for oneself and one's team, Anthropic recommends having Claude help with the customization. The packages made from these file-based pieces are the plugins that Anthropic added to Cowork.